**Q: Which env vars switch a Claude Code self-hosted runner to Bedrock or Vertex, and where do they go?**

Set exactly one provider's variables in the runner's environment, such as the container spec or service unit, then restart the runner. For on-demand runners, set them on the workload your `spawn-runner` hook starts.

Amazon Bedrock:

```bash
export CLAUDE_CODE_USE_BEDROCK=1
export AWS_REGION=us-east-1
```

Google Cloud's Agent Platform, formerly Vertex AI:

```bash
export CLAUDE_CODE_USE_VERTEX=1
export CLOUD_ML_REGION=global
export ANTHROPIC_VERTEX_PROJECT_ID=YOUR-PROJECT-ID
```

Replace the region and project ID with your own. Configure every runner in the environment identically, because a requeued or resumed session can run on a different runner. Self-hosted environments are in public beta on Team and Enterprise plans.